A developer building a chain of automated steps sees that some steps need deep analysis, most are routine, and a few run at very high volume and must respond fast. She wonders whether to use one model for everything.

JAKALA, a Milan data and AI company, split the work by task. At the time of Anthropic's case study, its production agents, built on the Claude Agent SDK, used three models. Claude Opus 4.6 handled the most demanding analytical work. Claude Sonnet 4.6 was the default for agentic workflows. Claude Haiku 4.5 took the high-volume, latency-sensitive steps. Applied to the developer's pipeline, JAKALA's pattern would place the ordinary steps on the default model and move only the hardest analysis and the fast, frequent steps to the other two.